An app that depends on token counting, beta headers, the Files API, batch processing, stop sequences or prompt caching controls cannot get them through Apple's Foundation Models framework. All six lack a representation in the framework's provider protocol. They are therefore absent from Claude for Foundation Models, the Swift package (in beta) that lets a `LanguageModelSession` use Claude as its model. These six are named examples of a wider rule, under which any Messages API feature that the protocol cannot express is unavailable.